Developers who may not be machine learning experts found AI less onerous to implement once ML ops, security, and data governance were centralized into a shared foundation that any team could safely use. "They can now implement AI in a safe and sustainable way, which has really accelerated our impact to customers," said Chief Scientist Christfried Focke in an Anthropic case study. He was describing the platform-first AI strategy of the real estate software company AppFolio.